**Which Inference hooks URL do I send prompts to so they get checked? I expected something to call, the way the Compliance API works.**

There's nothing for you to call, because the direction is reversed. With the Compliance API, you call Anthropic's API. With Inference hooks, Anthropic calls you: your Claude Enterprise organization, or its security vendor, operates an HTTPS service known as the AI security server, and Anthropic sends an HTTPS `POST` to its configured endpoint with the conversation transcript in the body. Your server replies with an `allow` or `deny` verdict.

Since your side receives the traffic, verify the sender. Once your organization generates its signing secret, each request is signed according to the Standard Webhooks specification.